Keeping secrets in tool output away from Claude takes a single function in Claude Code: the function redacts them before Claude reads the output. One function can likewise decide a permission request by approving or denying it, intercept a tool call to block, rewrite, or retry it, or alter a prompt before the model receives it. Anthropic gives these four as capabilities of mods, the TypeScript functions that hook into Claude Code's events.